**What does Claude actually do inside Armanino's document request tool?**

It writes the explanation a client receives when a submitted document is wrong. Armanino's request tool, which auditors use to ask clients for documents, uses Claude to automatically generate formal notes. Each note explains why the document is incorrect and gives the client detailed guidance. Auditors previously wrote such rejection emails manually. In Anthropic's case study on the accounting firm, AJ Yawn, Partner in Charge for Product and Innovation, described the standard the team set: "We needed this Claude-powered experience to act like a seasoned auditor."